**Two ways to book freight, by tool name**

Freight bookings are covered by a pair of tools, one named `rates_book_without_rate` and the other `rates_instant_book`. They are the only two with "book" in their names in a list of 16 tools. That list belongs to Flexport, a plugin in the Claude marketplace whose other tools deal with shipments, company users, network searches, quotes and pricing.